**Q: I assumed "Computer access" was the switch that lets people continue Claude Code sessions from their phone. Is `computer_access_enabled` the field to check?**

No, those are two separate settings in the Compliance API response from `GET /v1/compliance/organizations/{organization_id}/settings`.

`computer_access_enabled` is the admin setting "Computer access". It reports whether members can let Claude access their computer's files, apps and browser from scheduled tasks, Claude on the web or the Claude mobile apps.

What you described is Claude Code Remote Control, which lets members use claude.ai or the Claude mobile app to continue Claude Code sessions running on their computer. Its field is `claude_code_remote_control_enabled`, shown to admins as "Remote Control".